A Zoho Books user's snapshot shows invoiced revenue, and says so, because no profit-and-loss (P&L) endpoint is available; bank balances and overdue invoices are read alongside it. Xero users get cash position, receivables and P&L trend instead. QuickBooks users see their cash balance, revenue for the month to date, outstanding receivables and overdue invoices. These ledger reads are specified in business-pulse, the snapshot skill of Anthropic's small-business plugin.